# Plan Mode and Auto Mode in Claude Code Compared

Anthropic's AI-native SDLC playbook (August 21, 2026) describes two ways of working in Claude Code during the Build stage. They follow one another, since auto mode also begins with a plan the engineer has approved.

| | Plan mode | Auto mode |
|---|---|---|
| Role | Default starting point | Applying an approved plan |
| Claude's access | Reads the codebase, changes nothing | Applies each change without a per-edit prompt |
| Engineer's work | Supplies the approved `spec.md`, is interviewed, corrects the plan | Reviews artifacts after longer autonomous sessions |

**Plan mode** addresses a weakness of traditional practice, in which the approach stays with one engineer and reviewers meet only the finished diff, too late for quick rework. The corrected plan is committed as `plan.md`. Design review therefore precedes code generation, and the mode enforces that because Claude cannot edit files before acceptance. The log shows the plan, its revisions and who accepted it. Engineers approve routine changes; a tech lead or architect takes whatever the organization classes as higher risk.

**Auto mode**, which the playbook also calls auto-accept, is tied to conditions. It becomes the default for routine work, meaning a tight `spec.md`, a small blast radius and code already covered by tests. That happens as four guardrails mature: a tuned `CLAUDE.md` (the context file Claude reads each session), skills encoding policy, hooks blocking unsafe actions, and a test suite Claude can run.

The playbook credits auto-accept with moving the engineer away from watching edits as they happen. Used with worktrees, it allows parallel work for individuals and across the team, and the playbook calls it fundamental to running the SDLC autonomously and closing the loop in Stage 6 (Maintenance).